**Q: I've been told the Vanta plugin in the Claude marketplace is read-only, so it shows you failing compliance tests but you still have to go fix them somewhere else. Is that right?**

No, it goes further than reporting. The Vanta plugin supports three steps, all from inside a Claude session. First, you can list the compliance tests that are failing in Vanta's security and compliance platform. Second, you can get remediation context specific to a particular test. Third, you can fix failing tests with code changes. That last step is handled by the plugin's Fix Test skill, which writes infrastructure-as-code (IaC) remediation against your local code and opens a pull request when you are ready. The plugin reaches Vanta through the Vanta MCP server.